**An older web app that refuses to be framed**

Darius inherited a ten-year-old inventory website for a chain of hardware stores. It works in a normal browser tab, but when his MCP App loads it in an `<iframe>` inside its view in Claude, nothing shows. He suspects a mistake in his MCP server and starts rereading its code.

The browser's developer console on the Claude page points elsewhere: the error names `X-Frame-Options`. For a site embedded in an MCP App, that message means two things are true together. The site sends `DENY` or `SAMEORIGIN` in its `X-Frame-Options` header, and it sends no `frame-ancestors` directive, which is the directive that restricts which pages can frame a site. The cause sits in the website's own response headers, so Darius fixes it there by sending a `frame-ancestors` directive that lists his connector's sandbox host and `https://claude.ai`.